Kenji, a freelance editor, asked Claude for help organizing manuscript notes and later found a new file among his Google files that he never confirmed. He would like to say yes or no before each change.

With the Google Drive connector, some settings let Claude act without asking first. In the **Auto** permission mode, for example, Claude can create files, and share, move, or trash the files it created. New conversations can start in **Auto**.

Kenji should check the approval settings before he asks for a change. If his message box has a permission mode setting, he selects **Manual**, which can also read **Manually approve**; in Claude for iOS and Android it is under **+**. He should also open his connectors, select **Google Drive**, and confirm under **Tool permissions** that tools that make changes are at **Needs approval** rather than **Always allow**. Scheduled tasks each have their own approval mode.